Claude Managed Agents, a suite of composable APIs for building and deploying agents at scale, is available beyond its two AWS options. On the native Claude Platform, Anthropic runs the infrastructure. A further option, self-hosted Claude Managed Agents, lets customers run agents in their own environment; it was in private beta when Anthropic announced the public preview for Amazon Bedrock.